**Our agent has been revised a lot. Will listing its versions in Python only hand me the first page?**

The API paginates the results, but the Python SDK can fetch every page for you. In Claude Managed Agents (beta), an agent is a versioned configuration, and `client.beta.agents.versions.list(agent.id)` gives you its full history. Iterate over the result with an ordinary `for` loop and you walk all of it:

```python
for version in client.beta.agents.versions.list(agent.id):
    print(f"Version {version.version}: {version.updated_at.isoformat()}")
```

Each entry has a `version` number and an `updated_at` timestamp, which lets you track how the agent has changed over time. You don't need your own paging logic for this loop.